A tier spend cap is the monthly maximum attached to each of the Start, Build, and Scale usage tiers on Claude Platform on AWS. It is measured against the organization's usage for the calendar month. Once usage reaches it, API requests fail with HTTP 429, and retries keep failing until 00:00 UTC on the first day of the next month or until the organization moves up a tier. Request a higher tier to raise the cap or to get access back sooner.